A team runs a recipe-suggestion app on an older Claude model with a prompt written long ago. They want to move to a current model and pay less, but they refuse to ship worse suggestions. They already keep a set of graded test requests.

Their situation suits an eval-driven cost-reduction search. An eval is a repeatable test that scores the app's output quality. The search aims to lower the cost of a Claude-powered app while holding quality equal or better, and it is typically run during a migration from an older model and prompt to a current pair.

The eval is a precondition. Every candidate configuration has to be scored against it, since a cheaper setup only counts if quality holds. The recipe team's graded requests play that role. A team with no eval should use the no-eval cost checklist instead, which begins with caching and leaves the model for last.